Elena, a senior site reliability engineer, told her team she won't rely on an internal assistant whose confident paragraphs she has to double-check by hand. She wants to see where an answer came from, and when the assistant doesn't know, she would prefer a name to contact.

Two instructions in the prompt for an "Ask the Company" agent in Claude Cowork address this. The first tells Claude to cite the source every time. Engineers trust the link more than the prose, and a citation makes the answer verifiable. The second asks for "the owning team or channel" when Claude is unsure, which gives it something to fall back on. Elena then receives a pointer to follow up on in place of a guess to verify. One phrasing that covers both is "cite the source, and tell them who to ask if you're not sure."